**Should I hand a long eval run to a subagent so my session isn't blocked?**

*I'm running `/claude-api hillclimb` interactively, and my eval takes about an hour. Wrapping it in an `Agent` seems like the obvious way to keep chatting.*

Don't wrap it. In the `/claude-api hillclimb` loop, which improves a Claude-powered app by repeatedly changing it and re-running a fixed eval, the runner is launched as one `Bash` call with `run_in_background: true`. The background job is the eval command itself, with no `Agent` or subagent around it. Eval runs can take minutes to hours, and backgrounding the command leaves the conversation free for your questions during that time. When the command exits, a completion notification arrives in the session.